**Q: Has Claude changed how quickly other food banks can get started on FreshTrak?**

According to Anthropic's case study, yes. With Claude, Mid-Ohio Food Collective cut onboarding and training time for partner food banks by 50%. When the case study was written, the Food Collective was also bringing on five more of the country's largest food banks. FreshTrak is the Food Collective's software platform for pantries, soup kitchens, shelters and food banks. Expanding it had long been difficult, since each food bank is a separate organization and each state regulates federal food programs in its own way, which meant adapting the software by hand for every deployment.